**The bundled dataviz skill in Claude Code 2.1.314**

The dataviz skill bundled with Claude Code received two updates in version 2.1.314. It answers requests for donut and pie charts with ranked bars, or with a segmented bar that prints its values. It also advises printing y-axis tick labels in full under 10,000, and horizontal ones in full under a million where they fit.